# Reading a plugin version: the record and the files

A plugin version in the Plugins API is an immutable snapshot of a plugin's files from one upload. Two read endpoints expose it, and both require the `read:plugins` scope on an Enterprise Admin API key. The API serves Claude Enterprise organizations only; Claude Platform (Claude Console) organizations and organizations with HIPAA readiness enabled cannot use it.

**The record.** `GET /v1/organizations/plugins/{plugin_id}/versions/{version}` returns one version as an object. The `{version}` segment takes a version ID or the literal `latest`. The word `latest` is resolved when the request is made, to whichever version the plugin's `latest_version_id` names at that moment. The Python SDK takes the version first, as a positional argument, and the plugin as a keyword:

```python
import anthropic

client = anthropic.Anthropic()

version = client.organization.plugins.versions.retrieve(
    "latest",
    plugin_id="plugin_01Hq3vX8kZcN2mB7pR4tY9wL",
)
print(version.id, version.manifest_version)
```

**The files.** Adding `/content` to that path gives `GET /v1/organizations/plugins/{plugin_id}/versions/{version}/content`, which responds with the stored `.zip` archive and `Content-Type: application/zip`. Here `latest` is not accepted: the segment must be a version ID. The ID can come from the plugin's `served_version_id` (the version members are served), from its `latest_version_id`, or from a call to `.../versions/latest` like the one above.

The content endpoint does not depend on the content scan. A version that is withheld from members can still be downloaded, which lets an administrator look at what it contains. The archive arrives exactly as it was stored. When the plugin is organization-owned and sits in a `manual` marketplace, that same archive can be uploaded again, unchanged, as a new version, on the condition that it satisfies the upload requirements currently in force.